Where did this change to a deployment workflow Skill come from? An enterprise that stores its Agent Skills in a Git repository wants assurance about the origin, or provenance, of the Skill files it deploys. Checksums address a different question, namely whether the deployed files match the reviewed ones. For provenance, the practice to adopt is using signed commits in the Skill repository.